# Questions and Answers: Finding Smaller Namespaces in the Anthropic C# SDK

Beyond the main message types, the Anthropic C# SDK for the Claude API keeps several features in dedicated namespaces. These questions cover four of them.

**Is there something in C# that runs tool calls automatically?**
Yes. `BetaToolRunner` handles automatic tool execution loops, which means it repeats the cycle of running the tools Claude requests and returning their results. It's in beta. Import `Anthropic.Helpers.Beta` to use it; the SDK's other beta helper utilities are found there too.

**Where are the shared beta constants?**
They're in `Anthropic.Models.Beta`. Three namespaces have `Beta` in their names, and each has a distinct job:

- `Anthropic.Models.Beta` provides shared beta constants.
- `Anthropic.Models.Beta.Messages` provides request and response types for the beta endpoint.
- `Anthropic.Helpers.Beta` provides `BetaToolRunner` and related helpers.

**Which import does the Files API need?**
Its types are declared in `Anthropic.Models.Files`, and the client exposes its operations under `client.Files`.

**Where do Batch API types live?**
Look in `Anthropic.Models.Messages.Batches`, one level below the non-beta messages namespace.

**What would a file touching all four import?**

```csharp
using Anthropic.Helpers.Beta;             // BetaToolRunner (beta)
using Anthropic.Models.Beta;              // shared beta constants
using Anthropic.Models.Files;             // Files API types
using Anthropic.Models.Messages.Batches;  // Batch API types
```